A grocery chain's engineer is connecting a Google Cloud Storage bucket for a Claude-based demand forecasting assistant. Activation returns a 400, so he reapplies the setup and resends within seconds, over and over.

That loop skips both the diagnosis and a required wait. His call is the Claude Admin API activate request for External Storage, the registered bucket in customer-owned storage with Enterprise Frontier Safeguards (beta). On Google Cloud Storage, a failed check gives a 400 error whose `error.details.error_code` is `storage_verification_failed`.

He reads each `message` in `error.details.failed_checks` and does what it says. If the fix involves applying the setup again, he waits 10 minutes afterward, and only then resends the activate request. When a `message` tells him to create new External Storage, he creates it and activates the new one instead of the original.